**Am I right that I don't have to sit and watch a Claude Managed Agents session while it works?**

You are. Claude Managed Agents sessions run in the cloud, and the product's manager, Jess Yan, says this means she can "walk away and come back to find the work done." She ties this to a broader claim about automation: processes that could never scale, because every launch has its own quirks, are now easy to automate using Managed Agents. In her article "Product development in the agentic era," Yan adds that every agent run feels energizing to her instead of tedious.